**Routing rules: which message does each incoming text belong in?**

While an agent on the Claude Messages API runs tools, its harness collects text from several places. Each piece has a proper destination in `messages`. One destination is the mid-conversation system message, a `role: "system"` entry that speaks with the application operator's priority. The rules below assume Claude Opus 5.6.

| Incoming text | Destination |
|---|---|
| Output of a tool, such as a test report | A `tool_result` block |
| A retrieved document or other third-party content | A `tool_result` block |
| A follow-up typed by this conversation's end user | A system message that opens with "The user sent the following message while you were working." |
| Text from the application, such as a decision or a handoff note | A system message that opens with "This app received the following while you were working." |

The opening lines matter on Claude Opus 5.6, which might ignore text such as a decision or a handoff note when nothing introduces it.

The third row lets a remark like "also update the changelog before you finish" reach Claude without restarting the turn. It covers only the conversation's own end user, and words from anyone else are not relayed this way. It also excludes Claude Sonnet 5.5 and Claude Haiku 5.5, where the user's words go in a `text` block after the last `tool_result` in the same `user` message.

Timing is fixed as well. If text arrives while a tool is still running, the harness holds it. A system message with content that lands between an `assistant` `tool_use` block and the `tool_result` answering it produces a 400 error. The slot opens once the `user` message with the `tool_result` blocks is in place, ahead of Claude's next turn.